Before launching a customer support assistant, a product manager asks her engineers how much Claude traffic the company as a whole is allowed to send. Nobody on the call has the numbers, and she wants them pulled programmatically for the launch plan.

List Organization Rate Limits, in the Claude API beta reference, returns them:

```
GET /v1/organizations/rate_limits
```

This endpoint lists the Messages API rate limits for the organization. Its path contains no workspace ID or other placeholder, so the engineers have nothing to fill in. It is a different call from List Workspace Rate Limits, `GET /v1/organizations/workspaces/{workspace_id}/rate_limits`, which lists the rate limits of one workspace. Her question concerns the whole organization's use of the Messages API, so the shorter path is the one to call.